Designs and decks made in the Design and Slides beta on Claude Desktop with a third-party provider, announced November 19, 2026, can't be shared with other users inside Claude. Exporting is available for both types, with different formats for each. A design exports to HTML, PDF, and PNG. A slide deck exports to PowerPoint, PDF, and HTML.